**Q: My understanding is that the Zoom Meeting SDK's `onRecordPrivilegeChanged` fires when permission is taken away too, not just when it's given. Is that so?**

Yes. `onRecordPrivilegeChanged(bool bCanRec)` is called when the user gains the privilege to record and also when the user loses it, and `bCanRec` says which happened. The example listener in the Zoom plugin's Windows local recording guide takes an optional permission callback in its constructor, typed `std::function<void()>` and defaulting to `nullptr`, and stores it as `m_onPermissionGranted`. It logs both outcomes but invokes the callback only when `bCanRec` is true and a callback was supplied:

```cpp
void MeetingRecordingCtrlEventListener::onRecordPrivilegeChanged(bool bCanRec) {
    std::cout << "Recording privilege: " << (bCanRec ? "GRANTED" : "REVOKED") << std::endl;
    if (bCanRec && m_onPermissionGranted) {
        m_onPermissionGranted();
    }
}
```